Two developers on a ticketing app want a security check right now, at a moment they choose. Elena has finished a small feature branch and wants one look before opening a pull request. Kofi is preparing a major release and wants something far more thorough.

Claude Code offers two on-demand tools. Elena types this in her session:

```text
/security-review
```

It runs a one-time, single-pass security review when she asks, and it covers only the changes on her current branch.

Kofi's need fits the Claude Security plugin, the deep-scan option. It runs a multi-agent vulnerability scan of a repository or a diff, and its findings and patches are independently reviewed. Both tools differ from the security-guidance plugin, which runs automatically once installed and reviews code as Claude writes it.